MCP servers are how agents in Claude Managed Agents connect to outside services such as Slack and Asana. As an example, an agent that produces a recurring report on SaaS pricing can post a link to the report in Slack and create a review task in Asana, performing both actions through MCP servers during its run.